A litigation paralegal is asked to build a table matching each element of a patent claim to a competitor's product, and to load the firm's own exhibits for the job. She hopes the patent connector she added to Claude can handle both.

With the DeepIP connector, she should plan to do that work another way. The opening summary of DeepIP's Claude marketplace listing does mention running "DeepIP claim-chart workflows for signed-in users." The detailed description, however, states: "Claim-chart analysis, context creation, and document import are not available on this connector. Every tool on this connector is read-only retrieval."

What the connector does give her through Claude is search and retrieval. Claude can retrieve patent details, look up file histories and cited prior art, and search case law. By the detailed description, the claim-chart analysis and the import of her exhibits fall outside this connector.